The timeout on a programmatic tool call, meaning a call that Claude's code makes from the code execution container on the Claude API, is about 4 minutes. Once it passes, the code stops waiting for your result. The paused response carries an `expires_at` timestamp, but that moment falls after the timeout, so it must not serve as your deadline. Send each result as soon as you can, and consider implementing faster tool execution.